**`amount` changes with the payer on the cost endpoint**

`amount`, a field returned by the cost endpoint of the Usage and Cost Analytics API, reflects what a request cost you. Under Linked billing (Claude Platform OAuth, a Beta Service), it holds your cost for a request that you pay for, by the same measure as **Your spend** in the Claude Console. For a request that the linked customer pays for, it is 0. Its companion field `list_amount` ignores who was billed and carries the request's list price in both cases.